**Apart from hitting an expiry date, what events can make a Claude API key go dead? I'm writing our offboarding runbook.**

Each type of Developer API key on Claude Platform has its own end condition. A personal key stops working when its owner leaves the organization or is removed from it. A service account key stops when the service account is archived. A legacy workspace key stops when the workspace it was created in is archived.

Scope adds two more cases for your runbook. If a personal or service account key is scoped to one workspace, it also stops when its owner loses access to that workspace, or when the workspace is archived. Someone who stays in the organization but loses access to a workspace therefore loses the keys scoped to it.